Content that has stopped being retrievable and no longer counts against your storage quota has not necessarily been permanently deleted. In the Claude Files API, a file past its `expires_at` time may be kept for a limited period for safety review first. That is why expiration should be treated as lifecycle management, with no guarantee of deletion at that moment. When a file needs to go earlier than scheduled, the call is `DELETE /v1/files/{file_id}`.